**Showing what an off-format supplier bid left out**

When a supplier's bid does not follow the response format mandated in `bid-comparability.md`, Claude for Manufacturing can show exactly which fields are missing, because one of its handoff contracts is the very shape that format asks for. Under it, `supplier-quote-request` emits every bid at ingest, compares the bids, and emits a selection record once the buyer decides. `quote-build` then takes the awarded bid as an outside-processing line. This contract, the eighth, dated 2026-10-13 and part of the supplier RFP loop, is `supplier-bid.md`.